**Player configuration, rendering and licenses in Claude**

License information for Bitmovin's Player is covered in Claude by `player_get_license`, `player_list_licenses` and `player_list_license_domains`. A player configuration has two tools, `player_describe_player_config` and `player_validate_player_config`, and rendering a stream falls to `player_render_stream`. Together these six make up the Player group of the Bitmovin connector, the integration that connects the Bitmovin platform to Claude.